**`final.stop_reason` after an uninterrupted Claude stream (Python)**

`final.stop_reason` still matters when a Messages API stream ends with no interruption. In the Anthropic Python SDK, `final` comes from `stream.get_final_message()` after the text loop, and `partial` holds the collected text. Any value other than `"end_turn"` marks the reply as incomplete; `"max_tokens"`, for example, means it reached the length limit. The value `"refusal"` means Claude declined to respond, so the code empties the reply, and the app should clear the text from the user's screen.

```python
if final.stop_reason != "end_turn":
    print(f"\n[incomplete: {final.stop_reason}]")
refused = final.stop_reason == "refusal"
reply = "" if refused else partial
```